Security posture has a lower rate limit of its own in the Compliance API, keyed to the parent organization like the shared limit of 600 requests per minute. A request that the shared limit lets through counts against the endpoint's limit too, so one that the endpoint's limit refuses has still used a shared request. A 404 counts against both limits when Security posture isn't available to the requested organization, when that organization's Security posture page has been turned off, or when the endpoint doesn't serve the organization.